Some settings on the Config page belong to features that Claude for Government does not offer, and neither a tenant administrator nor an organization owner can change or unlock them. The lock on these settings does not come from the tenant. Anthropic placed it at the application level and is the only party able to alter or remove it. Such settings are marked **Locked by Anthropic**.